**Q: Anthropic.Vertex 0.7.0 → 1.0.0. Breaking? What changed?**

Yes, it was marked as breaking. Version 1.0.0 of Anthropic.Vertex, the package in the Anthropic C# SDK for using Claude through Vertex AI, was released on 2026-10-21 and added support for the new API version 2026-10-21. That one item was listed both as the release's feature and as its breaking change.

The API version identifier matches the release date, so 2026-10-21 names both the day that 1.0.0 came out and the API version that it added. The previous release, 0.7.0, came out a day earlier on 2026-10-20. Because of the breaking-change marker, test your C# application when you move from a 0.x release to 1.0.0.